**Where does my prompt text go in a Claude request from Rust, and which types do I bring into scope?**

Wrap the prompt in `MessageParam::user(...)`, which makes a user turn (a message from you to Claude). Then give that value, inside an array, to the `.messages(...)` method of the request builder:

```rust
use anthropic::{
    Client,
    types::messages::{MessageCreateParams, MessageParam, Model},
};

let question = MessageParam::user("Suggest a name for a bakery.");
let params = MessageCreateParams::builder()
    .model(Model::ClaudeOpus5_6)
    .max_tokens(1000)
    .messages([question])
    .build();
```

In the Anthropic Rust SDK, `Client` sits at the crate root, while `MessageCreateParams`, `MessageParam` and `Model` come from `anthropic::types::messages`. Mind the square brackets: a single turn is still passed as `[question]`. After `.build()`, send the request with `client.messages().create(params).await?` from an async function.